`Origin` is the request header that brings the Claude API's browser rules into play. There are two such rules: the requirement to send `anthropic-dangerous-direct-browser-access: true`, and the block that some organization and workspace settings place on browser requests. Neither applies to a request that lacks `Origin`. Browsers attach the header, whereas HTTP clients running on a server normally leave it off.